**How `create_subagents` shares the team clock**

The `create_subagents` handler spawns helper agents for the lead agent in the Python Claude Cookbook notebook "Multi-agent teams under latency pressure and budgets" (September 18, 2026). It gives each helper the same `clock` object and the same `show_clock` setting that the lead uses. The clock line is a short elapsed-time stamp appended before every Messages API call when `show_clock` is on, and a helper's first one therefore reports the team's elapsed time instead of 0s.

```python
coro = run_agent(
    hub,
    clock,  # the TEAM clock: a helper's first line shows team elapsed, not 0s
    h,
    # other arguments omitted
    show_clock=show_clock,
)
```